**I heard customer-owned storage is S3 only. True?**

*We call the Claude API directly, set up through the Claude Console, and all our infrastructure is on Google Cloud.*

Not for you. The Claude API set up in the Claude Console is Claude Platform, and there Enterprise Frontier Safeguards (EFS, in beta) accepts a bucket in either Amazon S3 or Google Cloud Storage. A Google Cloud Storage bucket is a supported choice.

The single-provider rule belongs to two other platforms. Claude Platform on AWS takes Amazon S3, which may be where the rumor began. Claude Models on Google Cloud (Anthropic managed) takes Google Cloud Storage. The place where you use Claude decides the bucket's provider, so check again if you move traffic to another platform.